**`src/proxy.ts` in the road trip planner**

`src/proxy.ts` gates every `/api/*` route of the road trip planner quickstart in anthropics/claude-quickstarts. It applies two conditions: `Host` must be loopback or appear in `ALLOWED_HOSTS`, and `Origin` must match `Host`. The routes spend the server's credentials without any login, so a new route belongs under `/api/`, where it stays behind this gate.